**Turning numbers from channel messages into a chart**

A team may have figures sitting in its channel messages, such as request volume in a triage channel, and no data warehouse hooked up. Those posted figures can still be turned into a chart. Claude Tag, which a team adds to a channel as @Claude, draws it from what people wrote there, so a warehouse connection is not a requirement for this kind of chart.